Twenty-one tools make up the toolset of one browser-control plugin in the Claude marketplace. Alphabetically, the tools are `back`, `blur`, `click`, `close`, `console_logs`, `dom`, `elements`, `elementsFromPoint`, `fill`, `focus`, `forward`, `hover`, `keypress`, `list_tabs`, `navigate`, `new_tab`, `reload`, `screenshot`, `select`, `show` and `tab_detail`. The plugin that offers this set is Kapture Browser Automation, which lets AI assistants like Claude control web browsers through a Chrome DevTools extension.